An example spec and an uncertainty request are two ways to improve a design spec draft in Claude Cowork. Drop an example you like into the working folder, the folder Claude reads from, and Claude matches your structure and voice. Add "flag anything you're not confident about" to the prompt, and you know where to look first when you review the draft.